Midway through a staging test of a pet-sitting booking app, one engineer approves the Claude login while another toggles app settings. The server then trades the authorization code for tokens and receives `unauthorized_client`. The first engineer assumes that the code is spent.

In signing in with Claude, a Beta Service that can change, `unauthorized_client` on a code exchange can mean that **Offline access** was turned off after the person approved a request containing the `offline_access` scope. This refusal doesn't use up the code. The team turns **Offline access** back on from the app's **Permissions** tab and sends the same code again before it expires.

When that isn't what happened, and `unauthorized_client` on the code exchange has any other cause, the step is to contact the Anthropic account team.